A contributor changed a default value in hand-written code of Anthropic's Rust SDK, and the automated compatibility check passed. She wants to know whether that means she is in the clear. According to the CLAUDE.md file in anthropic-sdk-rust, it does not.

Where CI runs the `detect-breaking-changes` job, it checks the generated tests from a base against the contributor's branch. The base is the `breaking-change-baseline` tag when the repository has one, and otherwise `main`. With neither a tag nor `main`, the job skips.

The job has blind spots that the file lists: it misses most breaks in hand-written API, all changed defaults and all newly rejected inputs. Contributors have to call those out themselves, so her changed default needs to be flagged by her even though the job passed.